**Worked example: finding the minimum Python Claude Agent SDK version for a project**

A team is building a report generator on the Python Claude Agent SDK and must choose a lower bound for the dependency. The method is to match each requirement to the release that introduced it, then take the highest version.

1. *The agent's answer must be machine-readable.* Version 0.1.7 added structured outputs, which let agents return validated JSON matching the developer's schema.
2. *A run should continue if the primary model is unavailable.* Version 0.1.7 covered this as well. Its automatic fallback model handling, which brought parity with the TypeScript SDK, makes the SDK use a fallback model in that case.
3. *Inputs are long.* Version 0.1.12 added the `betas` option to `ClaudeAgentOptions` for enabling Anthropic API beta features. The value it supported at that version was `"context-1m-2025-08-07"`, for an extended context window. This was a beta feature.
4. *The app needs message identifiers for undoing file changes.* Version 0.1.17 put a `uuid` field on `UserMessage`, exposing the identifiers that `rewind_files()` needs for file checkpointing.
5. *Extended thinking needs fine-grained control.* Version 0.1.36 added the `thinking` field to `ClaudeAgentOptions`, along with the `ThinkingConfig` types `ThinkingConfigAdaptive`, `ThinkingConfigEnabled` and `ThinkingConfigDisabled`. The older `max_thinking_tokens` field was deprecated in that release, and `thinking` took precedence over it.

The highest version on the list is 0.1.36, so that is the lower bound. Without requirement 5, the bound would fall to 0.1.17.